# Review comments on a draft Claude Code onboarding guide

A colleague drafted three statements for an internal guide to Claude Code. Each needs a correction before the guide is published.

> "Our server-managed settings apply to everyone in the organization, however they log in."

**Comment:** This overstates their reach. Settings configured in a claude.ai Team or Enterprise organization are not delivered to a Claude Code session that authenticates with an Anthropic Console API key. Suggested wording: "Sessions that use a Console API key do not receive the server-managed settings from our claude.ai organization."

> "Buying Enterprise gives us Zero Data Retention automatically."

**Comment:** The plan is right and the word "automatically" is wrong. Among the subscription plans (Pro, Max, Ultra, Team and Enterprise), Zero Data Retention for Claude Code exists only on Enterprise. It sits outside the standard Enterprise plan, though, and Anthropic must enable it separately for an account that qualifies. Suggested wording: "Zero Data Retention requires separate enablement by Anthropic and is limited to qualified Enterprise accounts."

> "People on a cloud provider can't use PDF input, vision or extended thinking, because those are Claude Code subscription features."

**Comment:** Please remove this claim. Those three are capabilities of the Claude model, not features of Claude Code. They work on each provider that offers the model in question, whether that is Amazon Bedrock, Microsoft Foundry or another one. Suggested wording: "Vision, PDF input and extended thinking come with the model, so check that your provider offers the model you plan to use."